`{"type": "computer_toolset_20260801"}` is the whole declaration for Claude's computer use toolset in a Messages API request. Placed in the `tools` array, that one entry provides member tools (individual desktop actions) such as `screenshot`, `left_click`, `type` and `zoom`. The request goes out without a beta header. Pair it with a user message that requires working on the desktop. With the Python SDK:

```python
client = anthropic.Anthropic()

response = client.messages.create(
    model="claude-opus-5-6",
    max_tokens=1024,
    tools=[{"type": "computer_toolset_20260801"}],
    messages=[{"role": "user", "content": "Save a picture of a cat to my desktop."}],
)
print(response)
```

The toolset isn't currently available in Claude Managed Agents.